A developer building a property-management app asks Claude to read tenant maintenance emails and reply in JSON. Her workaround is a long prompt describing the keys she wants, followed by regular expressions that dig the object out of the reply. Every new field means more prompt wording and more parsing code.

Structured outputs on Claude Platform address this directly. The feature makes Claude's response follow a JSON schema, a formal description of fields and their types, which the developer sends with the request. She would define fields such as unit number, issue description and date in a schema and include it in the API call. In the Python SDK, that means writing a Pydantic model and passing the class as `output_format` to `client.messages.parse`. The shape of the reply then comes from the schema she supplied.